**A user typed while the summary was still being written**

During background compaction on the Claude API, a user of a `claude-sonnet-5-6` assistant sends another message and gets a reply before the summary is ready. That exchange ends up behind the compaction block, in the same position as recent exchanges deliberately excluded from a compaction request. Both kinds are called kept turns. An application needs to care about their thinking only when it returns thinking blocks to a model with preserved thinking and retains turns after the block, after a summary of its own, or after a cut. The feature is in beta under `compact-2026-09-04`.